A tutoring company's coordinator, Sofia, has to set up 350 online lessons in one afternoon. Her script schedules them all under one host user and stops succeeding after the first hundred.

The cause appears in the rate limiting guide of the Zoom plugin, in Anthropic's knowledge-work-plugins repository. Zoom limits meeting and webinar create or update operations to 100/day per user, resetting at 00:00 UTC. The limit applies to all Meeting/Webinar IDs hosted by a specific user, so it is a total across that host's meetings rather than a count for each meeting.

For bulk creation, the guide says to distribute the meetings across multiple host users. At 100 operations each, Sofia needs at least four hosts to create 350 lessons in one day. Any updates she makes that day count toward the same host's 100.